**Q: I've gone through each interview separately. What does Anthropic's synthesize-research skill have Claude do next, across the whole set?**

The next stage is cross-interview analysis, which the synthesize-research skill in Anthropic's product-management plugin places after individual interviews are processed. Claude is told to do five things. It looks for patterns, meaning observations that appear across multiple participants. It notes frequency by counting how many participants mentioned each theme. It identifies segments by checking whether different types of users show different patterns. It surfaces contradictions where participants disagree, which the skill says often reveals meaningful segments. Finally, it finds surprises, the results that challenged prior assumptions.